**Generic icons, slide videos that don't play, and missing widgets in Claude Desktop on 3P**

A user of Claude Desktop on third-party (3P) may report the message "There was a problem displaying content from" with a connector's name in place of that connector's interactive MCP App widget. The same user may see generic icons for connectors and websites, and slide-deck videos that won't play. Meanwhile, Claude's HTML files in the Claude tab keep opening as working pages, and from version 20.3155.0 its React files do as well, without Anthropic's preview page. All of this is the expected result of an administrator setting the managed-configuration key `disableNonessentialServices` to `true`.